Running plain `claude` in PowerShell ISE, in some IDE output panes, or with stdout redirected doesn't open the Claude Code interactive UI, because that UI needs stdout to be a real terminal. Claude Code switches to non-interactive mode, identical to `claude -p`. A prompt is mandatory there, so a launch without one fails with a message that mentions a flag the user didn't pass:

```text
Error: Input must be provided either through stdin or as a prompt argument when using --print
```